Writing up last Tuesday's outage, an incident commander needs to query a specific stretch of time in New Relic and produce summaries of the alerts and of the effect on users. She asks which tools Claude has for that work. The New Relic connector for Claude provides four that match:

```
execute_nrql_query
convert_time_period_to_epoch_ms
generate_alert_insights_report
generate_user_impact_report
```

`execute_nrql_query` runs NRQL, the query language used against New Relic data. `convert_time_period_to_epoch_ms` is a utility tool whose name describes turning a time period into epoch milliseconds. The two report tools correspond to the connector's alert insight and user impact reports: `generate_alert_insights_report` for the first and `generate_user_impact_report` for the second. All of them work within the accounts and data her New Relic user can access.